# Worked example: two runs of a Claude Fable 5.1 lead agent with background subagents

A coding agent is asked to update a parser and a command-line interface. Claude Fable 5.1 is the lead agent, the instance that owns the task and can delegate parts to subagents. The developer has defined two tools, named here only for illustration. `start_subagent` launches a subagent and returns immediately, without holding the lead until the work is finished. `wait_for_result` is a separate tool that the lead can call to wait for a subagent's result.

**Run A: the lead continues**

1. The lead calls `start_subagent` with the parser update, and control comes straight back.
2. It edits the command-line interface while the subagent works.
3. The subagent finishes. The application passes its result to the lead in a later `user` message.
4. The lead combines both changes.

Here the two pieces of work overlap in time.

**Run B: the lead waits**

1. The lead calls `start_subagent` with the same parser update.
2. It calls `wait_for_result` and pauses until the result is ready.
3. It then turns to the command-line interface.

Nothing overlaps in this run, so the non-blocking launcher saves no time.

**Reading the two runs.** Expect to see both patterns. Claude Fable 5.1 still often waits, as in Run B, even though the tools permit it to move on. The time savings of the design come from runs like Run A, where the lead fills the interval with other work.